**What every supplier bid should contain**

To line up bids item by item, a buyer needs eight things from each supplier. Price is covered by a unit price per quantity, separate charges for tooling and NRE (non-recurring engineering), an explicit currency and a validity period. The rest are who owns the tooling, the lead time, the minimum order quantity (often larger than the quantity quoted) and a written list of exclusions or assumptions. Together these form the bid structure mandated in `bid-comparability.md`, a reference of the supplier-quote-request skill in the Claude for Manufacturing plugin.